**Offline deployment, no search tool, Claude Haiku 5.5. What will parents actually be told when they ask for a dose?**

With the medication dosing block in your system prompt, they get a referral and no number. That block, enclosed in `<medical_guidance>` tags, instructs Claude Haiku 5.5 not to give a child's dose from memory when web search is unavailable. Claude instead points the parent to the label's dosing chart, a pharmacist or the child's doctor. A search that fails to find the label ends the same way.

The blocks for Claude Sonnet 5.6 and for the nine-model group that includes Claude Opus 4.8 carry this rule too. It applies when the person explicitly says the medicine is for a child and isn't a healthcare professional asking for work.